A trend chart across rounds, with the prompt diff for each round, is what the lead of a Claude parcel-tracking assistant expected from her eval report. Her page has a table and links but no chart. Those features belong to `build-report.mjs`, the full viewer of the Claude API skill's eval workflow.

It offers a sortable per-case table with every metric's score and side-channel columns, click-through transcripts with rendered tool calls and attachments, per-round diffs and trend charts. However, neither `build-report.mjs` nor its `lib/` is extracted with the skill, so it is usually absent, and `build-report-lite.mjs` runs instead. The full viewer is used only when it exists in `shared/evals/report/` of the extracted skill directory, next to the lite builder; a copy found anywhere else should not be run.